**Our product uses tenant IDs. Is there anything extra to fill in when declaring Enterprise Managed Auth support for our Claude connector?**

There is one additional field, and it applies when two things are true: you selected **Claude-issued** under **Identity sources your server accepts**, and you use tenant IDs, the `aud_tenant` value that names a customer's workspace. In that case, set **Tenant ID field in Claude-issued setup** to either **Required** or **Optional**. You do this in the developer portal (https://claude.ai/directory/manage) after clicking **Declare support** on your listing's **Auto-connect** card, then enter your **Setup guide for admins** URL and save. Enterprise Managed Auth, which Claude calls auto-connect, is available on Team and Enterprise plans, and Anthropic marks only Verified listings as supporting it.